**Q: Do I need exact phrases to trigger each part of the "Ship Your First Managed Agent" workshop?**

No. In Anthropic's anthropics/cwc-workshops repository, the workshop's `AGENTS.md` (its notes for the coding agent that writes the code) says: "Match the intent, not the wording." It gives examples of what learners might type:

- "get the agent online", "start" or "part 1" means Part 1.
- "give it a team of investigators", "add multiagent" or "part 2" means Part 2.
- "give it memory", "make it remember" or "part 3" means Part 3.
- "let it write a postmortem PDF", "add the report" or "part 4" means Part 4.

Typing "next" also works. The coding agent takes it to mean the lowest-numbered part that is still a stub, that is, still unimplemented.